**If I send a made-up slash command through `claude -p` or an Agent SDK app, will I get "Unknown command" back?**

Not on Claude Code v2.1.274 and later. That reply is given only in an interactive terminal session. Everywhere else, Claude Code passes your prompt to Claude as an ordinary message, with a note saying the command didn't run. This covers `-p` runs, Agent SDK applications, the Desktop app's Code tab, the chat panel of the VS Code extension, cloud sessions, and cloud scheduled tasks.

Built-in commands are the exception. If you submit a built-in command that can't run in one of those sessions, Claude Code tells you it isn't available and does not forward it to Claude.